The test request for zero data retention (ZDR) access is a single call, sent through the workspace for eligible end customers (your company's customers), to a model that your terms cover. It applies on the Claude API, Claude Platform on AWS, and Claude Models on Google Cloud (Anthropic managed). As long as access is off, the response is a `404` or the `400` error for model-specific data retention requirements. Don't enable 30-day retention in that workspace to make the error disappear. If it persists, contact your account team.